Raúl, a QA engineer, copied a starter skill file into his Claude Code plugin and rewrote it to summarize test failures. It works when he types its command, yet Claude never uses it unprompted, which is what he wanted.

The cause is one line he inherited in the frontmatter, the block between `---` lines at the top of the skill's `SKILL.md`:

```markdown
---
name: summarize-failures
description: Summarize failing tests
disable-model-invocation: true
---
```

In Claude Code, `disable-model-invocation: true` means that Claude doesn't run that skill on its own. Raúl should delete the line from this skill, and from any other skill he wants Claude to run by itself. For a skill he only ever wants to start by typing its command, the line should stay.